Claude Cowork produces better drafts with two small additions. First, drop an example you like into the working folder, the folder Cowork reads from, and Cowork matches that example's structure and voice. Second, add "flag anything you're not confident about" to the prompt. The flagged items show where to look first when you review what Cowork wrote.